**`Cloud gateway sign-in was not completed`**

`Cloud gateway sign-in was not completed`, shown with a TLS certificate mismatch, ends a Claude Code session after `/login` has finished the browser sign-in to a Claude apps gateway. It means that on the first request after sign-in, the gateway presented a certificate that didn't match the fingerprint Claude Code had pinned. As a result, Claude Code kept no gateway credential. There are two usual causes: replicas behind one address that serve different certificates, or something on the network path that intercepts TLS.